One point of uptime on a roofing line is worth about a million dollars a year, provided the company is sold out, according to CEO David Humphreys. That figure explains why reliability came first when his company decided where to apply AI. In the twelve months before his interview with Anthropic, he said, uptime improved by five points, with no extraordinary capital spending and no meaningful change in maintenance staffing. The roofing lines in question belong to TAMKO Building Products.